Proxy read timeouts need the same increase as the model gateway's own read timeout when replies in self-hosted Claude Managed Agents don't stream. Raise both the gateway and each of its proxies to match `limits.model_call_timeout`, which has a 20-minute default. The adjustment applies in two situations: as the fix when only long replies fail without streaming, and as the first step of turning streaming off.